A non-ZDR project on Claude Models on Google Cloud (Google managed) is a new Google Cloud project for requests that shouldn't get zero data retention (ZDR), such as those from ineligible customers using models your terms cover. Configure it to meet the 30-day data retention requirement of the models it uses. Ask your Anthropic account team to keep ZDR off it, and leave it unlinked in the Verification Portal until they confirm.